To run code at the moment recording permission is granted, the partner-built Zoom plugin's Windows example passes a permission callback into its Zoom Meeting SDK recording listener. The constructor argument has type `std::function<void()>` and defaults to `nullptr`, so it may be omitted. The listener invokes it only when the flag `bCanRec` is true. That flag arrives whenever the right to record is gained or lost, through `onRecordPrivilegeChanged(bool bCanRec)`.

```cpp
using PermissionCallback = std::function<void()>;

MeetingRecordingCtrlEventListener(PermissionCallback onPermissionGranted = nullptr);

virtual void onRecordPrivilegeChanged(bool bCanRec) override;
```